**How do I get a status summary out of the post-closing tracker in the corporate-legal plugin, and what's in it?**

Use Mode 3, Status Report, of the integration-management skill in Anthropic's claude-for-legal repository:

```
/corporate-legal:integration-management --report [--deal [code]]
```

The mode reads the tracker's current state and builds a report in six parts. An executive summary comes first, a paragraph of 2-3 sentences on overall status, the biggest risk and the key win since the last report. Next are Required Consents and contract assignment broken out by tier. The legal-owned workplan follows, split into overdue items, items due this week and items completed since the last report. Blockers and decisions needed, then upcoming key dates, finish it.